**Reloading plugins without invalidating the prompt cache**

A plugin reload can invalidate a session's prompt cache, and the TypeScript Claude Agent SDK has been able to hold such a reload since version 0.3.268. A host asks for this behavior with the following call:

```ts
Query.reloadPlugins({ holdOnCacheImpact: true })
```

At the level of the control request, the request is named `reload_plugins` and the corresponding field is `hold_on_cache_impact`.